**Q: I run platform engineering. How do I judge whether a coding agent's policy can't be undone by individual developers, and whether the code it writes is safe to ship?**

Anthropic's enterprise guide to securing coding agents, dated November 23, 2026, covers both. On "Can policy be locked centrally?", a good answer is managed settings with hard-deny rules a local user can't override, which sets minimum standards individuals can't undo. The weak answer is "Per-developer config files, and an honor system policy doc."

On "Is the code the agent writes secure?", the guide warns that code volume is scaling and vulnerabilities can ship unless checks scale with it. A good answer is automated security review with a person approving high-risk changes. "The model is trained to write secure code" is the weak answer.